**Rotating a key that the Helm charts don't manage**

Suppose you run your own workers, the processes that poll a self-hosted Claude Managed Agents server, with an environment key that you created by hand. A `helm upgrade` on the Kubernetes install won't renew it, because the charts look after only the key that they made. You replace such a key yourself: issue another key for the same environment, switch the workers over, and revoke the earlier key last. The tool for issuing and revoking is the admin CLI `cma-server-admin`, found in the release archive's top directory.